Senior leaders decades removed from writing code built Slack applications that streamlined daily operations, some of them including dad jokes, and staff whose ideas once needed months of help from development teams innovated in real time. Anthropic's customer story reports both at TELUS and credits Claude with the change. It frames them as the realization of the company's "everyone should be a builder" philosophy.